**If my walkthrough shows a control is well designed, that covers operating effectiveness as well, doesn't it?**

It does not, at least as the audit-support skill in Anthropic's finance plugin separates the two. Walkthroughs, which trace a transaction from end to end, evaluate design. Operating effectiveness is a different question: did the control actually operate as designed throughout the testing period? The skill says you answer it through testing by inspection, observation, re-performance and inquiry. Sample sizes have to be sufficient to support a conclusion, and the testing must cover the full period of reliance.